**Q: My homemade history trimming sometimes splits a tool call from its result. If I switch to the Claude API's built-in summarizing, what comes back, and does it deal with that?**

It does. The Claude API's native compaction, the `compact_20260112` context edit (beta `compact-2026-01-12`), handles tool-use pairing across the summary boundary, the point where the summary replaces the earlier turns. Tool-use pairing means the match between a `tool_use` block and its `tool_result`.

The summary arrives as a typed content block of type `compaction`, which slots natively into the conversation, so you don't wrap it in a message format of your own. Your client still has one job: serialize the block back as `{"type": "compaction", "content": block.content}` so the next request includes it.